**Using a checkpoint archived before a key rotation**

A planned rotation of the signing key does not invalidate old checkpoints (signed commitments to the log's contents) from Anthropic's Access Transparency transparency log (beta). The verifier key set retains earlier keys, so an archived copy still verifies against it. One thing changes for users of the `axt-verify` tool: when a now-retired key signed the archived file, `--from` is the wrong flag, and the file must be supplied with `--from-trusted`.